The example prompt in Claude Academy's "Visualize program data" use case has four parts. It describes the uploaded CSV, listing six programs and columns such as completion rates, satisfaction scores and pre/post-test averages. It names the deliverables: an Excel dashboard with multiple analysis sheets and a PowerPoint presentation of 8-10 slides. It states that the board cares most about program satisfaction, completion rates and demonstrable learning outcomes. Finally, it gives Claude design direction, asking for consulting-firm quality and colors that feel professional but warm.